Oskar, a sysadmin who lives in the terminal, wants to set his organization's accepted network addresses to one IPv4 block and one IPv6 block without writing a program. The Claude API's Replace IP Allowlist endpoint handles it in one curl call:

```bash
curl https://api.anthropic.com/v1/organizations/ip_allowlist \
    -H 'Content-Type: application/json' \
    -H 'anthropic-version: 2026-10-21' \
    -H 'anthropic-beta: admin-ip-allowlist-2026-10-22' \
    -H "Authorization: Bearer $ANTHROPIC_API_KEY" \
    -d '{
          "ip_ranges": ["192.0.2.0/24", "2001:db8::/48"],
          "ip_ranges_version": "<version from the read>"
        }'
```

He fills in `ip_ranges_version` with the value from the read his change is based on. The `anthropic-version` header is optional, while the `anthropic-beta` header is required and its absence returns `404`. Ranges missing from `ip_ranges` are removed, and while the list is enforced it must include the address Oskar is calling from. The IP Allowlist API is in beta for Claude Enterprise and Claude Console organizations.